**Claude API upload: what's the form field called?**

It's `file`. On the Claude API's Upload File endpoint, `POST /v1/files`, the contents of the file you're uploading go in a form-data body parameter named `file`, and its format is binary. In curl you write that as `-F 'file=@/path/to/file'`, with your own path after the `@`. A complete request looks like this:

```bash
curl https://api.anthropic.com/v1/files \
    -H 'Content-Type: multipart/form-data' \
    -H 'anthropic-version: 2026-10-21' \
    -H "Authorization: Bearer $ANTHROPIC_API_KEY" \
    -F 'file=@/path/to/file'
```

The only other body parameter on this endpoint is `expires_in_seconds`, which is optional, so a request whose form contains just the `file` part is enough to upload.